Weekly updates, meeting prep, catch-ups and triage come around again and again, yet they never quite justify a tool of their own. Anthropic's product guide singles out recurring work of this kind as the place where the gap between needing to do a task and having it finished narrows most notably. The product it credits with narrowing that gap is Claude Cowork, a version of Claude that runs multi-step tasks on the user's behalf.